**A free SEO toolkit for Claude Code**

Claude Code users who want search engine optimization (SEO) help at no cost have an option in the Claude plugin marketplace. The plugin is called SearchFit SEO. According to the description on its marketplace page, it is an AI-powered toolkit that is free to use and puts professional-grade search optimization into Claude Code itself. Its tagline begins "Free AI SEO toolkit."